**I couldn't make it to Anthropic's Code w/ Claude event in San Francisco this year. I assume it was all live-only and I just missed it?**

No, Code w/ Claude 2026 San Francisco was recorded, and the recordings are available to replay. The material falls into three kinds: keynotes, demos, and conversations with the teams behind Claude. Anthropic's Code w/ Claude pages on claude.com describe it in these words: "Keynotes, demos, and conversations with the teams behind Claude. Recorded at Code w/ Claude 2026 San Francisco and ready to replay." Someone who was not in San Francisco for the 2026 event can therefore still watch recorded keynotes and demos and hear from the teams that work on Claude.